**Bringing content into view in browser use**

An element that has a reference such as `ref_2` can be brought into view without choosing a direction or distance. The Claude API's browser use toolset (`browser_toolset_20260801`) does this with `scroll_to`, which takes a `RefTarget`. Wheel-style movement at a particular viewport position is a separate action, measured in notches: 3 when unspecified, at least 1 and at most 10. It goes `"up"`, `"down"`, `"left"` or `"right"`. That action is the `scroll` member, with a `CoordinateTarget` in `target`, a `scroll_direction` and an optional `scroll_amount`.